**Sending a prompt with your own tool attached, in TypeScript**

A server built with `createSdkMcpServer` holds custom tools for the Claude Agent SDK, and Claude gets access to them when the server accompanies a prompt. Give the server a key such as `converter` in `mcpServers`, approve its tool in `allowedTools`, and nest both under `options`. That object is the argument to `query`, and a `for await` loop reads each message it produces.

```typescript
for await (const message of query({
  prompt: "How many pounds is 5 kilograms?",
  options: {
    mcpServers: { converter: converterServer },
    allowedTools: ["mcp__converter__convert_units"]
  }
})) {
  console.log(message.type);
}
```